**Minimum Claude Code version** and **Maximum Claude Code version** set version bounds in Claude for Government. Claude Code below the minimum does not start and tells the member to update. Claude Code above the maximum does not start, and the maximum applies only to the command-line tool. The defaults are no minimum and no maximum. Both are in the Claude Code category of the **Config** page, which during early access appears once the agency has access.